`all(call.name == "wait" for call in calls)` is the test that decides whether Anthropic's Python loop for async tools on the Claude Messages API pauses. When it is true, the loop holds the response until the first running call finishes or the limit runs out. That limit is the smallest of your maximum wait and the integer `timeout_seconds` inputs. When it is false, the limit stays 0: finished calls are collected and everything is answered right away.

```python
limit = 0
if all(call.name == "wait" for call in calls):
    timeouts = [call.input.get("timeout_seconds") for call in calls]
    limit = min([MAX_WAIT_SECONDS, *(t for t in timeouts if isinstance(t, int))])
```